**A path that looks inside the plugin can still be rejected**

`./commands/deploy.md` appears to stay within a Claude Code plugin, yet it is refused if it is a symlink to an outside location such as `/home/user/shared/deploy.md` and the marketplace symlink rules don't permit that link. Spelling the exit out, as `../shared-utils` does, gets a component path refused as well. You can recognize the symlink case by the words "it resolves to" followed by the real location. Both cases produce the error "path escapes plugin directory".